For looking at money that has moved through a Pine Labs merchant account, Claude has a small group of tools to call on. Transactions are covered by `getLastTransactions`, settlements by both `getSettlementList` and `getSettlementByUtr`, and payouts by `getPayoutSummary`. All four appear in the tool list of the Pine Labs One connector in the Claude plugin marketplace.